Tired of confirming each change to her project's Claude configuration folder, Ingrid, a mobile developer, added this to `.claude/settings.json`:

```json
{
  "permissions": {
    "allow": ["Edit(.claude/**)"]
  }
}
```

The prompts kept coming. `.claude` is a protected path in Claude Code, with a few exceptions, and `permissions.allow` rules in settings files do not pre-approve writes to protected paths. The safety check runs before Claude Code evaluates allow rules from settings, so moving the entry to `~/.claude/settings.json` wouldn't change anything.

The permission mode still determines the result: prompted in `default` and `acceptEdits`, routed to the classifier in `auto`, denied in `dontAsk`, allowed in `bypassPermissions`. In the modes that prompt, Ingrid can look for an option in the prompt that allows edits to the project's `.claude` folder for the current session.